**The "Assign seat tiers to members" check in Claude for Government**

**Assign seat tiers to members** is a check on the Claude for Government Readiness page. It is unfinished when an active member has no seat tier, and a member without a seat tier cannot use Claude. The organization owner clears it on the Users page, provided a seat is free. On that page, a member without a seat shows **Unassigned**.